**Q: I ran the cell that edits Claude's plan in the Claude Cookbook synthetic test data recipe, exactly as written, and `planning_text` didn't change. Is it broken?**

A: Most likely your plan is worded differently. The Python recipe "Generate synthetic test data for your prompt template" edits `planning_text`, the plan Claude wrote in `<planning>` tags, with a plain string replacement:

```python
planning_text = planning_text.replace(
    "each with a question and answer format",
    "each with a question and answer format and associated number.",
)
```

The recipe calls `claude-sonnet-5-5`, and the planning text can differ between runs, so the first phrase may not appear in yours. Run `print(planning_text)`, copy a phrase that is really there, and rewrite the replace to match that wording.